`useScreenShareUsers()` is a hook in `@zoom/videosdk-react`, the React SDK for the Zoom Video SDK, that returns the users currently sharing their screen. The entries are user IDs. Each ID is passed to a `ScreenSharePlayerComponent` as both `key` and `userId`, and those players go inside `ScreenShareContainerComponent`, the required container for screen share players.

```tsx
const screenshareusers = useScreenShareUsers();

<ScreenShareContainerComponent>
  {screenshareusers.map(userId => (
    <ScreenSharePlayerComponent key={userId} userId={userId} />
  ))}
</ScreenShareContainerComponent>
```